A systems administrator ran a pilot that put Claude in staff members' Google Docs, Sheets, and Slides. The pilot has ended, and he needs to take it away for everyone without visiting individual accounts.

The extension is Claude for Google Workspace (in beta for Pro, Max, Ultra, Team, and Enterprise plans), and an admin removes it for the organization from the Google Admin console:

1. Go to Apps, Google Workspace Marketplace apps, Apps list.
2. Select "Claude."
3. Click "Uninstall app."

Timing matters if he checks the result straight away. Removal takes effect for all users the next time they reload a file, so a colleague who has kept a document open has not yet reached that point. He can ask staff to reload their open files to complete the change.